Cited tax answers across 30+ jurisdictions are the headline claim of one Claude marketplace listing, but its coverage has a clear centre. UK tax is the core, while Ireland, the US, Australia, Canada, and New Zealand are among the additional jurisdictions supported. That listing belongs to Revax, whose MCP for its tax research platform can be added to Claude.